**Q: Does a broken prompt cache hurt equally on every Claude model?**

Relative to a cache read, no. Writing to the 5-minute cache costs 1.25x the input price, but the read price depends on the model, so the gap between a write and a read does too. At list prices:

- **Claude Fable 5.2, Claude Mythos 5.2, Claude Fable 5.1, Claude Mythos 5.1:** reads cost 0.025x input, so a write is 50 times a read.
- **Claude Opus 5.5, Claude Sonnet 5.5:** reads cost 0.05x, so a write is 25 times a read.
- **Claude Haiku 5.5:** reads cost 0.1x, so a write is 12.5 times a read.

When a change invalidates the cache, the affected prefix is billed as a write instead of a read.